Woodworkers describe a bookshelf to a cut-list planner, which runs Claude Haiku 4.5 with a set token allowance for reasoning. The developer also wants to compel a call to the board-length calculator and wonders whether a different model would permit the combination.

Switching models won't help. A set allowance means manual extended thinking, turned on with `thinking: {"type": "enabled"}`, and with it no Claude model can be forced to call a tool. Only the `tool_choice` types `auto` and `none` are supported, which excludes `any` and `tool`.

The relevant request fields should look like this:

```json
{
  "model": "claude-haiku-4-5-20251001",
  "max_tokens": 16000,
  "thinking": { "type": "enabled", "budget_tokens": 10000 },
  "tool_choice": { "type": "auto" }
}
```

The prompt then carries the instruction, in a line such as "Use the calculator tool whenever you need to work out a board length."